Building a breadcrumb view of where each Claude artifact has lived, a data engineer hits records with no source folder and others with no destination, and her parser crashes. Both cases are normal on `claude_artifact_moved` activities from the Compliance API feed, `GET /v1/compliance/activities`.

The destination is `parent_claude_artifact_folder_id`, a tagged folder ID of the form `cfld_...` for the folder the artifact sat in after the move. It is absent when the artifact ended up in no folder. The origin is `previous_parent_claude_artifact_folder_id`, the tagged ID of the folder that held it before. That field can be missing for two different reasons: the artifact was in no folder, or its earlier location could not be determined. Her view should therefore label a missing origin as "none or unknown", while a missing destination means no folder.